"Is it actually reusing the catalog?" asks the product manager of an auto-parts lookup tool. The Ruby developer marked the long parts catalog in the system prompt for caching last week, but the replies from Claude look the same as before, so the text of the answers settles nothing.

The evidence for prompt caching is in the response's usage object. The Anthropic Ruby SDK exposes two fields there for verifying hits: `message.usage.cache_creation_input_tokens`, for cache creation, and `message.usage.cache_read_input_tokens`, for cache reads. Printing both after each call, and comparing them across repeated requests that share the catalog, gives the manager numbers to look at.

```ruby
puts "created: #{message.usage.cache_creation_input_tokens}"
puts "read:    #{message.usage.cache_read_input_tokens}"
```